Classmethod, a Japanese cloud integrator, was gradually introducing mandatory AI-powered self-reviews before pull requests in several projects at the time of Anthropic's customer story. In these reviews Claude Code detected security risks and violations of the DRY and YAGNI principles, catching redundant code and unnecessary complexity before they reached production. Two commands gave instant context and feedback:

```
/explain-pr
/review-pr
```